Every workspace is in scope once a principal on Claude Platform on AWS is permitted to work with Safety Cases, the cases Anthropic sends an organization to investigate and answer. That breadth is the reason to restrict who receives the permission. To call the beta Safety Cases API, the IAM principal has to be allowed the two AWS STS actions that all callers need, together with the IAM actions for Safety Cases.